A teammate reviewing a recipe app's Kubernetes setup notices a federation rule ID and an organization ID inside Helm's release history. The developer, who is connecting Claude to an internal ingredients MCP server, starts planning a way to scrub them.

That effort is aimed at the wrong data. In the Anthropic Helm chart for MCP tunnels (research preview on Claude Platform), the `api.wif.*` values configure Workload Identity Federation for programmatic access. Values such as `api.wif.federationRuleId` and `api.wif.organizationId` are identifiers and not secrets, so having them in Helm release-history Secrets carries no risk.

What is sensitive at rest is the `mcp-tunnel` Secret, which the chart's setup component creates. It contains the tunnel token and the TLS private keys. The developer should apply the organization's standard practices for protecting Kubernetes Secrets to the namespace holding it, which is `mcp-tunnel` in the standard install.